**Decision guide: which Studytote skill fits the request?**

Studytote is a plugin in the Claude plugin marketplace on claude.com. Four of its study-coaching skills each handle a particular job, and the plugin's listing states when each one is meant to be used. The questions below match a student's request to a skill.

**Is the student asking what is coming up?**
Requests such as "what's due" or "what homework do I have" belong to whats-due. This skill shows the homework, assignments, quizzes and exams due soon across all of the student's courses, and it shows what to start first.

**Is the student asking about one specific piece of work?**
An assignment, essay or lab report points to assignment-coach. The skill helps the student understand the task, its rubric (the criteria used to mark it) and how to plan it. According to the listing, it does this without doing the work for the student.

**Has the student mentioned an upcoming test?**
A coming exam, midterm, final or quiz calls for exam-prep. It builds a revision plan and practice questions, using the student's own syllabus, lecture notes and weak topics as the material.

**Does the student want to be tested on saved cards?**
Phrases such as "quiz me", "review my flashcards" and "test me on my cards" fit flashcard-review. That skill runs a spaced-repetition review, a method in which cards return for practice at intervals, and it covers the student's saved cards that are due.

The word "quiz" appears in three of these descriptions. A quiz deadline is listed by whats-due, an upcoming quiz is prepared for with exam-prep, and "quiz me" is a cue for flashcard-review.